Anthropic's Compliance API has no record of on-device activity that never reaches Anthropic. This limit concerns local sessions, meaning sessions that take place on users' machines. A local file that Claude did not read is the typical example: it stays on the device and is not part of what the API returns. Developers reading local session transcripts should not treat them as a log of everything that happened on the computer.